**A hook that warns but blocks on crashes: Claude Code on Windows without Git Bash**

Some hook scripts exit 1 to warn, yet should stop the call if they crash. In Claude Code on Windows with no Git Bash, change such a script to exit 0 where it warns and set `"onFailure": "block"` (v2.1.295 or later), so warned calls proceed and crashes block. A `PreToolUse` hook can still display its warning by writing it to stdout in the `systemMessage` field of a single JSON object. The alternative, `"onFailure": "continue"`, suits only hooks whose failure should never stop the call, because exit code 1 then passes for warnings and crashes alike.